Someone who has already configured MCP (Model Context Protocol) servers in Claude Desktop can reuse them in Claude Code by importing them. On macOS or Windows Subsystem for Linux (WSL), the only platforms where this works, Claude Code reads Claude Desktop's configuration file from the standard path and shows an interactive dialog for choosing which servers to carry over. The command that starts this import is:

```bash
claude mcp add-from-claude-desktop
```